A debate-practice bot alternates strictly: the student argues, Claude rebuts. Its developer resends thinking blocks on a model with preserved thinking and wants early rounds shortened while the last two stay verbatim.

Keep-tail compaction (beta header `compact-2026-09-04`) handles this with a split by whole turns, a turn being one `user` message and its reply. In Python:

```python
KEEP_TURNS = 2
split = -2 * KEEP_TURNS
older, recent = history[:split], history[split:]
```

Run after a reply is appended, this puts the cut between a reply and the next `user` message. Send `older` with `compaction={"type": "summarize"}`, then place the returned block ahead of `recent`. The position meets the one kept-thinking condition that governs where a cut may fall. It settles nothing more: thinking in the two kept rounds remains valid only while all the conditions for kept thinking hold.